An incognito chat in Claude cannot be converted to a regular chat once it has been started, and it cannot be saved to chat history. Incognito chats are temporary conversations kept out of history and Claude's memory. The choice between incognito and regular therefore has to be made before the conversation begins.